A recipe site's editor notices that one advertising host keeps cluttering the search results her cooking agent works from. She is happy for it to search the rest of the web and only wants that host gone.

Her developer manages the agent with the Anthropic Terraform provider, where the `anthropic_beta_agent` resource describes a Claude Managed Agents agent. The attribute for this is `web_search.blocked_domains`, a List of String. The web search tool never returns a result whose host is one of the listed domains or a subdomain of one, so a single entry also covers the hosts beneath it.

```terraform
# under tools.agent_toolset_20260401.configs
web_search = {
  blocked_domains = ["ads.example.com"]
}
```

`blocked_domains` cannot be combined with `allowed_domains`, the attribute that limits results to listed domains. If the block already has an allow list, the developer has to choose one of the two.